**Q: What status should my Claude Managed Agents webhook handler return, including for events I don't care about? And does anything happen if it keeps failing?**

Return a 2xx once you have either handled the event or ignored it. Ignoring counts: an event you have decided to skip should still be acknowledged. According to the setup guide for the Slack bridge in Anthropic's claude-quickstarts repository, any other response triggers a retry of the delivery.

Repeated failure has a further cost. About 20 consecutive Anthropic delivery failures auto-disable your endpoint. A handler that returns errors for events it merely wanted to skip causes needless retries and counts toward that limit.